**Walkthrough: annotating a 1920x1080 chart that another service uploads (Python)**

A reporting service sends 1920x1080 chart images to a standard-resolution-tier Claude model and asks for the pixel position of a data point. Your job is to draw a marker on the original file, and you can't change the service. Resizing before upload is therefore unavailable, and the fallback is to rescale what Claude returns. That is possible because the upload's pixel dimensions are known. A PDF upload would not qualify.

```python
import math

def resized_size(width, height, max_edge=1568, max_tokens=1568):
    def fits(w, h):
        return (math.ceil(w / 28) * 28 <= max_edge
                and math.ceil(h / 28) * 28 <= max_edge
                and math.ceil(w / 28) * math.ceil(h / 28) <= max_tokens)
    if fits(width, height):
        return (width, height)
    if height > width:
        resized_h, resized_w = resized_size(height, width, max_edge, max_tokens)
        return (resized_w, resized_h)
    aspect_ratio = width / height
    lo, hi = 1, width
    while lo + 1 < hi:
        mid = (lo + hi) // 2
        if fits(mid, max(round(mid / aspect_ratio), 1)):
            lo = mid
        else:
            hi = mid
    return (lo, max(round(lo / aspect_ratio), 1))

def to_relative_coordinates(x, y, original_width, original_height,
                            max_edge=1568, max_tokens=1568):
    resized_w, resized_h = resized_size(original_width, original_height,
                                        max_edge, max_tokens)
    return (x / resized_w, y / resized_h)

rel_x, rel_y = to_relative_coordinates(1092, 409.5, 1920, 1080)
print((rel_x * 1920, rel_y * 1080))  # (1440.0, 540.0)
```

Suppose Claude answered (1092, 409.5). `resized_size` recovers the 1456x819 copy that Claude processed. Dividing gives the relative position (0.75, 0.5), and multiplying by the original width and height puts the marker at (1440, 540). A portrait image follows identical steps: (462, 653.5) on a 1075x1520 A4 upload becomes `(rel_x * 1075, rel_y * 1520)`, or (537.5, 760.0).

Both results rely on the default arguments, which are the standard tier's limits. If the service calls a high-resolution-tier model, pass `max_edge=2576` and `max_tokens=4784`. Under those limits a 1920x1080 image fits and is not resized.